The Config page in the Claude for Government admin portal exists at two levels, the tenant level and the organization level, and it works the same way at both. Each level offers an identical list of settings. A tenant administrator opens the tenant's version at **Settings > Config** in the tenant view. An organization's version is at the same path after the administrator selects **Switch to org view** and chooses the organization.